A developer setting up a utility-billing help desk on Claude Platform on AWS looks for a button to test his encryption key before using it. He finds none, selects the key for the workspace, and the save fails.

Claude Platform on AWS has no **Verify** step for customer-managed encryption keys (CMEK), so key problems appear when the key is attached. He prints the key policy and compares it with the policy on the setup page:

```bash
aws kms get-key-policy \
  --region <REGION> \
  --key-id <KEY_ARN> \
  --policy-name default
```

If attaching still fails, CloudTrail in the key's account holds the next clue. The denied `kms:` event there shows the calling principal and, for cryptographic calls, the encryption context. Once the cause is fixed, he clicks **Save** again.